Priya is building a changelog bot twice, once for a Node service and once for a Python batch job. In both she has a long if-statement inside her approval handler that says yes to searches and no to shell commands, and she would rather declare that up front.

The Claude Agent SDK has allow and deny rules for this. Allow rules approve some tool calls in advance, and deny rules block others. The option names follow each language's style. In TypeScript they are `allowedTools` and `disallowedTools`:

```typescript
const options = {
  allowedTools: ["Read", "Grep"],
  disallowedTools: ["Bash"]
};
```

The Python spellings are `allowed_tools` and `disallowed_tools`:

```python
allowed_tools=["Read", "Grep"]
disallowed_tools=["Bash"]
```

A tool that Priya leaves off both lists can still be called by Claude, and such a call goes to the active permission mode if it needs approval.